# Questions and Answers: Enabling Smart Summary in the Zoom Meeting SDK for Windows

**Where is this behavior demonstrated?**
The Zoom plugin, found at `partner-built/zoom-plugin` in Anthropic's knowledge-work-plugins GitHub repository, includes a Meeting SDK for Windows example on AI Companion features. It describes `IMeetingAICompanionController` as the provider of Level 3 sub-helpers, the interfaces obtained from the controller, for two AI-powered meeting features: Smart Summary, which produces meeting summaries, and AI Query, which answers questions about meeting content.

**How does an app learn that Smart Summary is available but switched off?**
It receives `onSmartSummaryStateSupportedButDisabled`, whose argument is an `IMeetingEnableSmartSummaryHandler*`.

**When can the current user enable it without further steps?**
Direct enabling is possible when `IsForRequest()` on that handler returns false, and the call to make is `EnableSmartSummary()`. If the method returns true, the plugin's example regards the event as a request from another user and leaves the decision to the host.

**Who is told when another user asks to enable the feature?**
The host or cohost is notified through `onSmartSummaryEnableRequestReceived`, which carries an `IMeetingApproveEnableSmartSummaryHandler*`.

**How is that request identified and approved?**
`GetSenderUserID()` returns the ID of the user who asked, and `ContinueApprove()` approves the request:

```cpp
void onSmartSummaryEnableRequestReceived(
    IMeetingApproveEnableSmartSummaryHandler* handler) override 
{
    if (handler) {
        unsigned int requesterId = handler->GetSenderUserID();
        handler->ContinueApprove();
    }
}
```